Translating a whole novel chapter in one call seemed simple, until the publisher's script failed with a very high `max_tokens` value. The refusal came from the Claude SDK itself. The developer's first idea was to split chapters into small pieces, although the script only needs one finished translation per chapter.

Streaming removes the obstacle without any splitting. The Claude SDK can refuse a request that is sent without streaming when it could run longer than 10 minutes, and a large `max_tokens` value is what triggers this. Each SDK has a threshold for it.

The script should keep its large `max_tokens`, send the request as a stream, and use the SDK's helper to collect the final message. It then works with one complete message, even though nobody watches the text arrive.